**A real agreement to test Claude summaries on**

*I'd like to try legal summarization tonight but have no lease handy. Is Anthropic's sample made up, and where do I get it?*

It is a publicly available sublease agreement sourced from sec.gov, and the Claude Cookbook's summarization recipe uses the same one. Anthropic's legal summarization guide fetches the PDF from the `anthropics/claude-cookbooks` repository on GitHub and keeps it in memory with Python:

```python
from io import BytesIO
import requests

url = "https://raw.githubusercontent.com/anthropics/claude-cookbooks/main/capabilities/summarization/data/Sample Sublease Agreement.pdf"
url = url.replace(" ", "%20")

response = requests.get(url)
pdf_file = BytesIO(response.content)
```

`requests.get(url)` downloads the file, and `BytesIO(response.content)` wraps the bytes so that a PDF library such as `pypdf` can read them and extract the text for Claude.